A ski resort's booking team had one request builder, written for the first-party Claude API, and in the second week of April 2026 wanted to send the same payloads through AWS without maintaining a second format.

The option announced on April 7, 2026 was Claude in Amazon Bedrock (`bedrock-mantle`), which brought the Messages API to Amazon Bedrock in research preview. Its endpoint at `/anthropic/v1/messages` used the same request shape as the first-party Claude API, so the builder's output suited it. The service ran on AWS-managed infrastructure with zero operator access.

At that point it was available in `us-east-1`, and a team had to contact its Anthropic account executive to request access. Those terms changed on April 16, 2026, when Claude in Amazon Bedrock opened to all Amazon Bedrock customers in 27 AWS regions.